A graduate student named Femi keeps a folder of hand-labelled bird recordings beside his analysis code. He doesn't want commands that his assistant runs to open that folder unnoticed, but he does want to say yes when a task really needs the recordings. Claude Code 2.1.354 added a setting for this case:

```
sandbox.filesystem.ask
```

The setting lists paths that sandboxed commands, meaning commands running in Claude Code's sandbox, can't open until the user allows them on a prompt. With the recordings folder listed there, a sandboxed command can't open it until Femi has allowed it. If he answers in fullscreen mode, the same release lets him click a choice on sandbox permission prompts as well as press its keys.